**What string does the SDK's group-by parameter expect?**

*Using the PHP SDK for the Usage and Cost Analytics API. Does grouping by a project tag have its own parameter, and what's the name for project IDs?*

Grouping by tag uses the regular `group_by` parameter, spelled `groupBy` in PHP and Java, `GroupBy` in C# and Go, and `--group-by` in the `ant` CLI. Give it the text that follows `group_by[]=` in the URL form, such as `claude_project_id` or `tags.claude_project[cost_code]`.

To filter by project, put the IDs in `claude_project_ids`. Its spelling varies:

- PHP: `claudeProjectIDs`
- Java: `claudeProjectIds`
- C#: `ClaudeProjectIds`
- Go: `ClaudeProjectIDs`
- `ant` CLI: `--claude-project-id`

Project and project tag reporting is a beta feature, with the header `analytics-usage-cost-2026-08-24`.